# Projects in Claude: Knowledge and Instructions

A project in the Claude apps is a self-contained environment. It keeps its own chat histories, its own knowledge base and its own customized settings, so a stream of work has a dedicated place to live. People use projects to organize information, generate ideas and streamline work, whether the goal is professional, personal or shared with a team.

Two components shape every chat inside a project.

**Project knowledge** is the set of documents uploaded to the project. Each time someone chats with Claude inside the project, Claude automatically considers this material alongside the prompt. The result is project-specific answers that match a team's goals, terminology and background, without the same files being uploaded again for each conversation.

**Project instructions** describe how Claude should respond. They can set the tone, expertise level, response style and desired outcomes, or simply add context about what the project is trying to achieve. One project might ask for a more formal tone, while another asks Claude to answer from a specific perspective for a specific industry. After they are saved, the instructions apply to every chat in the project, and they work alongside the user's preferences.

Knowledge supplies what Claude draws on, and instructions govern the manner of the reply.

A knowledge base can grow large enough to approach the context window limit. At that point Claude automatically enables RAG mode. RAG stands for retrieval-augmented generation: Claude searches the project knowledge and pulls in only what is relevant to the request. This expands the project's capacity by up to 10x while maintaining response quality.